**Does `agent_toolset_20260401` on my lead agent bundle in whatever MCP tools its subagents have? I figured the lead sees everything.**

It doesn't. In Claude Managed Agents (beta), MCP servers are agent-scoped: each agent definition declares its own servers and tools. If a researcher subagent declares the GitHub MCP server and your lead agent was created in Python with only this, the lead has no GitHub access:

```python
tools=[{"type": "agent_toolset_20260401"}]
```

The lead can delegate GitHub work to the researcher, which does have the server.

Inline agents follow a different rule. An inline agent is an unsaved agent that gets defined when work is handed out, so it has no definition of its own. It uses the MCP servers and tools of the agent that the session runs.